To find out what her terminal commands really send, a developer on a weather-briefing service was about to install a traffic-capture tool. Claude Platform's `ant` CLI can show this by itself. The global `--debug` flag prints the complete HTTP request and the complete response. It writes them to stderr, so she can redirect the trace to a file apart from the normal output:

```bash
ant models list --debug 2> trace.txt
```

Her team also runs a gateway that she wants requests to go through. A second global flag, `--base-url`, overrides the API base URL, and the two flags combine:

```bash
ant models list --base-url "$GATEWAY_URL" --debug
```

With both set, the command goes to the address in `GATEWAY_URL`, and the stderr trace shows the full exchange for her to inspect.